**Who keeps track of who belongs to an MCP Working Group or Interest Group? I assumed the Core Maintainers handled the roster.**

That job belongs to the group's own Leads (called Facilitators in Interest Groups). Under SEP-2149, the Final Model Context Protocol process proposal on group governance created 2025-01-15, all Leads maintain a members list and the matching access list in https://github.com/modelcontextprotocol/access. Leads also maintain the group's documentation. Membership work goes beyond record keeping: Leads are expected to proactively recruit and retain a broad, representative membership across organizations and perspectives. These duties hold for both Working Groups and Interest Groups.